**Q: Pile of reported issues on my Amazon listings. Can Claude sort out which matter and fix them?**

That is the job of `listing-issues`, a skill in the Amazon Selling Partner plugin, which connects an Amazon Seller Central account to Claude and is currently in beta. As the plugin's marketplace listing describes it, the skill fixes problems that surface as reported issues on a listing: missing or invalid attributes, and suppressions tied to an issue. It reads each listing's issues, looking at severity and enforcement, and prioritizes them. The plugin's listing also states that the seller reviews and approves every action.